A weekend hobbyist maintains a tiny relay server whose only job is hiding a Claude key from the users of her knitting pattern app. She would like to shut it down without putting the key inside the app.

App Attest authentication in Claude for Foundation Models removes both the key and the relay. The package is a beta Swift library for Apple's Foundation Models framework on the OS 27 betas. Each installation uses Apple's App Attest service to prove it is a genuine, unmodified build of the app she registered. Anthropic then gives that device a short-lived access token, and usage is billed to her workspace.

```swift
ClaudeLanguageModel(name: .sonnet5, auth: .appAttest(clientID: "clid_..."))
```

One condition applies: App Attest authentication is available only when the app sends its requests to the Claude API at `api.anthropic.com`. It also needs a physical device.